Token usage grows when Claude is allowed to take closer looks at an image, because each look means sending the conversation again plus a new magnified crop. That added cost is the trade-off for higher accuracy on small details such as chart labels. It applies to the zoom tool from the Claude Cookbook, a developer-implemented tool that crops a region from the full-resolution original image and returns it enlarged.